A memory store resource object is the JSON value that attaches a persistent memory store to a Claude Managed Agents session. Its `type` is set to `memory_store`, and `memory_store_id` names the store. Two more fields, `prompt` and `access`, are optional. The "Agents that remember" workshop from Code with Claude 2026 fills in all four, setting `access` to `read_write`:

```json
{"type":"memory_store","memory_store_id":"<id>","prompt":"...","access":"read_write"}
```

Here `<id>` stands for the store's ID and `...` for the steering text. The object is passed to the `--resource` flag when a session is created.